**Worked example: two runs of report-builder with a read-only skill folder**

This hypothetical case follows the instructions of the report-builder skill in Anthropic's small-business plugin, found in the GitHub repository anthropics/knowledge-work-plugins.

**First run.** A shop owner builds a weekly report whose primary metric is sales. The skill stores finished report definitions in `reference/saved_reports.md`, which ships with no entries and receives its first one after that report's first run. Here the append fails, because in an installed runtime the skill folder is often read-only. The skill forbids both dropping the definition and pretending it was saved. Claude is instead to write it to `report-definitions.md` in the working directory and tell the owner exactly where it went and what to do with it. The skill supplies this wording:

> "Saved the definition to report-definitions.md in this folder. Keep that file with your reports — drop it back in the chat next time and I'll rerun this without asking you anything."

**Second run.** A week later the owner attaches that file and writes "my sales report." The prescribed search begins with `saved_reports.md`, moves to `report-definitions.md` in the working directory, and ends with the owner's attachments, so the definition turns up even if the first two places hold nothing.

Matching goes by intent, because owners seldom use exact report names. "My sales report" points to the report whose primary metric is sales. Had the owner said "run the weekly one," Claude would pick the only weekly report, asking which if several existed. "Same as last time" selects the most recently run report, and "the Monday numbers" selects one whose cadence, or schedule, is Monday.